Because a goal in Claude Code is not evaluated while a subagent or background shell command is running, a stuck task could leave it waiting. From v2.1.234 onward, Claude Code addresses this after a default wait of 30 minutes: it gives Claude a list of the running tasks with a request to look at what they have output. Claude is asked to go on waiting where there is progress, and to repair or stop whatever has stalled. This step of the `/goal` command is called a check-in.